Code execution is a server tool on Claude Platform, declared with the type `code_execution_20260120` and the name `code_execution`. It lets Claude write Python and run it in a sandbox that Anthropic hosts. The response includes the Python that Claude wrote, the stdout from the sandbox that ran it, and a final text answer. Here it is in the Anthropic Python SDK with `claude-opus-5`:

```python
import anthropic

client = anthropic.Anthropic()

code_response = client.messages.create(
    model="claude-opus-5",
    max_tokens=1024,
    tools=[{"type": "code_execution_20260120", "name": "code_execution"}],
    messages=[
        {"role": "user", "content": "Calculate the mean and standard deviation of [1, 2, 3, 4, 5, 6, 7, 8, 9, 10]"}
    ],
)
```